**How does the sample container get the MCP library if it's only a stock Python image?**

It installs the package when the container starts. In the MCP tunnels quickstart for Claude Platform (research preview), the sample MCP server is the Compose service `hello-mcp`:

```yaml
hello-mcp:
  image: python:3.13-slim
  working_dir: /app
  volumes:
    - ./hello_server.py:/app/hello_server.py:ro
  command: sh -c "pip install --quiet mcp && python hello_server.py"
  restart: unless-stopped
```

The `command` first runs `pip install --quiet mcp` on top of `python:3.13-slim`, then launches `hello_server.py`. That Python script stays on your host and is mounted read-only into `/app`, the working directory. It defines one tool, `hello`, and serves on port 9000.